The `[spellcheck]` lines in Claude Code's debug log explain why prompt spell checking underlines nothing. To produce them, keep spell checking on, start Claude Code in debug mode, and type a word:

```bash
claude --debug
```

Then open `~/.claude/debug/<session-id>.txt` and find those lines. One of them names the checker program that Claude Code started, or lists the programs it looked for and didn't find. The lines after it give the reason checking stopped.